Imagine an Owner reviewing a Claude Enterprise MCP tunnel after a leak who sees both an unrecognized token, used by no cluster or host, and the team's own certificate authority (CA) revoked. Only the first matching case is followed, so the Owner revokes the token and moves to the compromised MCP tunnel response. An unknown certificate is treated alike, except that it stays unrevoked under the unrecorded-CA exception. With only the revoked CA, calls fail until it is replaced; new connect tokens go out first if a connect token leaked, and the engineer then follows "If the CA was revoked".